**Recovering previously imported data after an early automatic copy**

Data you had imported from a Claude Desktop export or a folder may be absent if Claude Desktop on third-party (3P) ran its automatic copy before 5.11492.0. For sessions, step 2 of the import wizard brings in what's still missing. Projects and scheduled tasks return without manual import on 5.11492.0 or later, with the tasks switched off, under two conditions: the automatic copy is still enabled, and the export was imported using **Import as my own**.